# Building a go-to-market function at the Scale stage

Go-to-market (GTM) refers to the marketing, sales and analyst relations programs that carry a product to new and broader audiences. Anthropic's Founder's Playbook for building an AI-native startup holds that organic, founder-led growth has a ceiling, and that most startups reach it in the Scale stage. It divides the work of building a real GTM engine among three tools.

Strategy belongs to Claude. The playbook says Claude can help create foundational resources from scratch, including market segmentation, messaging architecture, an analyst relations strategy, sales playbooks and investor-facing metrics narratives. Public investors, enterprise buyers and Wall Street analysts each use their own vocabulary and judge a company against their own standards. Claude's job, in the playbook's account, is to translate the product's value propositions into a product marketing approach that is relevant to each audience segment.

Execution falls to Claude Cowork, which the playbook calls the "tactical execution layer." Its duties are the recurring cycles that convert strategy into commercial motion: content pipelines, outbound sequences, logistics for analyst briefings, newsroom and PR cadences, CRM hygiene and pipeline reporting, among others.

Where the GTM motion needs product marketing infrastructure, Claude Code can build it. The playbook lists interactive demo environments, integration documentation, sandbox tenants, API references and technical one-pagers. Two arguments support this investment. Buyers expect to evaluate a product technically, so at the Scale stage a Loom video and a sales deck are no longer enough. The infrastructure also lets selling proceed asynchronously, or in the playbook's words, "a well-built demo environment closes deals while you're in board meetings."